**Listing a Claude Tag bundle's targets**

*I'm building a small admin page and want it to show the targets that belong to a given Claude Tag bundle. I don't know any target IDs up front, only the bundle's. Can the Anthropic TypeScript SDK work from that?*

It can. The beta `list` method in `bundles.targets` takes the bundle's ID as its first argument, followed by a params object. Below, `client` is your SDK client, `bundleID` identifies the bundle, and `params` stands for the request parameters:

```ts
const page = await client.beta.organization.claudeTag.bundles.targets.list(
  bundleID,
  { ...params },
);
```

The SDK performs GET /v1/organizations/claude_tag/bundles/{bundle_id}/targets and returns a `BetaClaudeTagBundleTargetsPageCursor`. That GET uses the same path as `targets.create`, which sends a POST instead.